**Q: I'm writing a switch statement over the event `type` for Managed Agents sessions. What's the full list of `agent.*` values?**

There are ten in the Claude API's beta Managed Agents sessions:

- `agent.message`
- `agent.thinking`
- `agent.tool_use`
- `agent.tool_result`
- `agent.mcp_tool_use`
- `agent.mcp_tool_result`
- `agent.custom_tool_use`
- `agent.thread_message_received`
- `agent.thread_message_sent`
- `agent.thread_context_compacted`

One asymmetry matters for your switch. `agent.tool_use` and `agent.mcp_tool_use` each have an `agent.` result type, but the list has no such type for custom tools. The client supplies that result in a `user.custom_tool_result` event. All ten strings are valid `types[]` filter values on the List Events endpoint, `GET /v1/sessions/{session_id}/events`.